**The `command` field in an MCP server entry**

*Q: My local MCP server config has a `command` field. I figured that's where I name the slash command for it, like `/mydb`, so I can call it from the Claude Code prompt. Right?*

A: No, that field has no connection to what you type at the prompt. A local stdio MCP server runs as a process that Claude Code starts, and the `command` and `args` fields of its configuration are what Claude Code starts it from. `command` names the executable to launch. Prompt commands such as `/clear`, `/model` and `/compact` are a different concept that happens to share the word. Put the program that runs your server in `command`, not a `/name`.